Amara launched Claude Code from her project root, asked it to work in an isolated copy, and then the session crashed. She has no session ID written down and wants the latest conversation back.

The `--continue` flag fits, because it chooses the session for her:

```bash
claude --continue
```

Claude Code picks the most recent session recorded under the directory she starts from. The isolated copy is a worktree, a separate working directory with its own branch. On Claude Code v2.1.359 or later, in interactive mode, `--continue` can also pick a more recent session that started in that directory and crashed in a worktree under `.claude/worktrees/`. Amara is on a recent enough version, so she runs the command interactively from the same project root where the crashed session began.